**I'm writing a validator for MCP notifications. Can I treat `params` as always optional?**

That would be too loose for the Model Context Protocol (MCP) 2026-07-28 schema. The generic `JSONRPCNotification` does mark `params` as optional, but individual notifications override it.

| Method | `params` | Type |
|---|---|---|
| `notifications/prompts/list_changed` | optional | `NotificationParams` |
| `notifications/resources/list_changed` | optional | `NotificationParams` |
| `notifications/resources/updated` | required | `ResourceUpdatedNotificationParams` |
| `notifications/subscriptions/acknowledged` | required | `SubscriptionsAcknowledgedNotificationParams` |

The two required cases carry data in their params. A resource update names the changed resource in `uri`, and a subscription acknowledgment reports the honored notification types in `notifications`. Your schema check should flag either of those messages when `params` is missing, while the two list-changed types permit its absence.